**Recovering from a prematurely archived default workspace**

The default workspace of a Linked billing app is where requests with customers' own access tokens run, and archiving it revokes those tokens. To recover after archiving it too soon, choose a new default workspace in the Claude Console. Then link again each customer who had a refresh token. Have each customer without a refresh token approve again, which means repeating the original approval with their existing user profile and no unlinking. Linked billing is a beta feature of Claude Platform OAuth.